**Most of the upgrade from Claude Opus 4.8 to Claude Opus 5.6 seems to be removing stuff. Is there anything worth adding for our coding agent?**

Try task budgets. They are suggested for agentic work when you migrate Messages API code to Claude Opus 5.6 from Claude Opus 4.8, Opus 4.7, Opus 4.6, Opus 4.5 or Opus 4.1. Keep in mind that the feature is in beta. Don't confuse task budgets with thinking budgets: Claude Opus 5.6 rejects thinking budgets, and code coming from Claude Opus 4.6, Opus 4.5 or Opus 4.1 should replace those with an effort level. The task budget suggestion isn't listed for moves from Claude Opus 5, Opus 5.5 or the Sonnet models.